**What a non-tool-result user block triggers**

A non-tool-result user block is user content other than a tool's output, for example ordinary text sent after a tool-use exchange. On Claude models that do not preserve earlier thinking, adding one has two effects: all previous thinking blocks (Claude's reasoning) are removed from context at that point, and the prompt cache is invalidated. This affects models other than Claude Opus 4.5 and later Opus models, Claude Sonnet 4.6 and later Sonnet models, Claude Haiku 5.5, and the Claude Fable and Claude Mythos models, all of which keep thinking by default.